**Q: Updated Claude Code and now `claude plugin test` fails on tests that were green last month. I didn't touch the plugin. Regression?**

It may be a deliberate change exposing failures that were previously hidden. Claude Code 2.1.292, released October 6, 2026, made `claude plugin test` stricter in two cases. First, a failed `expect` inside a hook that the test registered now fails the test. Second, a stub answer that the engine refuses now fails the test too. Before 2.1.292, both situations passed silently, so a green result could conceal a broken assertion or a refused stub. If your update crossed 2.1.292, look at the `expect` calls inside hooks your tests register and at the stub answers they supply.